The Data residency page of the Claude Console (`platform.claude.com/data-controls/residency`) is where a workspace's allowed and default inference geos, the geographies used for model inference, are changed. Select the workspace in the dropdown beside the **Data residency** heading. Under **Inference geo**, pick the permitted geos from **Allowed** and the fallback from **Default**, click **Save**, and then click **Confirm**. If the **Data controls** page opens instead, look for its **Data residency** section. Missing or disabled menus can mean that your role does not allow the change; an organization admin can make it.